**Which feature clients does the Zoom Video SDK for Web have, and do their methods all return the same type?**

Six Level 2 feature clients appear in the Zoom Video SDK for Web API reference that ships with the video-sdk skill of the partner-built Zoom plugin in anthropics/knowledge-work-plugins. They are `ChatClient`, `CommandChannel`, `RecordingClient`, `LiveTranscriptionClient`, `LiveStreamClient` and `SubsessionClient`, and in the SDK's hierarchy they sit beneath the singleton `VideoClient`. The return types are nearly uniform. Every listed method on these clients returns `ExecutedResult`, with a single exception: `getSubsessionList()` on `SubsessionClient` returns `Subsession[]`, an array of subsessions.